The GitHub MCP Server is the prototype server implementation named in SEP-2640, the Skills Extension for the Model Context Protocol (MCP). The prototype is pull request github/github-mcp-server#3046. SEP-2640 was created on 2026-04-23 and defines a convention in which a server exposes each file of an Agent Skill, a directory containing at least a `SKILL.md`, as an MCP resource, conventionally under the `skill://` URI scheme. It is the only server prototype the proposal lists.